A skill plus a loop is a Claude Code pattern that the Claude Code team suggests experimenting with. The skill captures a repeated workflow in `.claude/skills/<name>/SKILL.md`. The loop, started with `/loop`, runs a task locally on a recurring interval for up to 3 days at a time. Combined, they turn one of your most common workflows into something Claude Code repeats on a timer, in the form `/loop <interval> /<command>`.